**MCP Events (`io.modelcontextprotocol/events`)**

Events is an official Model Context Protocol (MCP) extension that lets a client subscribe to upstream events and receive them by one of three delivery modes: poll, push or webhook. Its identifier is `io.modelcontextprotocol/events`. A client uses it only if both client and server declare support in the `extensions` field of their capabilities. Not every client supports all three modes, and most implementations listed in the Extension Support Matrix predate SEP-3415 reaching Final and track the draft specification.